**Stuck. The Anthropic SDK can't obtain my IAM role's credentials when calling Claude Managed Agents on Amazon Bedrock. In what order should I try fixes?**

Start by upgrading to the latest version of the SDK. Only if the problem remains after that should you move to the workaround.

The workaround uses AWS CLI version 2 to load the credentials from an AWS profile into your shell. Swap `my-profile` for the name of your own profile:

```bash
eval "$(aws configure export-credentials --profile my-profile --format env)"
```

Run your program from that shell. The loaded credentials take priority over `AWS_PROFILE` there, and they expire. Once they do, run the command again and restart the program. Claude Managed Agents on Amazon Bedrock is in beta.